**I'm new to this. Do I have to learn some scripting format to tell Picsart Media Studio what to make, and what does it build from?**

No scripting format is needed. Picsart Media Studio, a plugin in the Claude marketplace, takes plain-language requests and turns them into editable scenes.

The raw material can come from several places: your own clips and photos, files stored in your Picsart Drive, text, and the plugin's built-in templates, looks, and transitions. One of the listing's sample requests shows the style: "Join these three clips into a 9:16 video with a transition on every cut." That sentence combines your clips with transitions, and the output is a scene you can keep editing.